**Q: When is `query()` in the Claude Agent SDK the wrong tool?**

Avoid the Python SDK's `query()` function whenever the work depends on earlier results, because it is stateless and each call begins with no memory. Three situations rule it out: multi-turn investigations that build on previous findings, iterative refinement of research after the initial results, and complex analysis that needs sustained context.

Suppose you ask "What are the top AI startups?" and then "How are they funded?" As separate `query()` calls, the second has no context about which startups you mean. Requests shaped like "find X, then analyze Y based on what you found" across queries call for `ClaudeSDKClient`, which maintains conversation history.